**Worked example: a shop owner checks an NDA with the LegalZoom plugin**

Suppose that a shop owner receives a non-disclosure agreement (NDA) from a supplier and wants it examined before signing. She has the LegalZoom plugin from the Claude plugin marketplace.

She begins by pasting the agreement's text; attaching it would also work. She then types the plugin's review command to get an AI-driven risk assessment:

```
/review-contract
```

A plain request would have been accepted too. One of the sample prompts in the plugin's listing matches her case: "Review this NDA for red flags". If her concern were liability in particular, she could use the listing's other sample, "What are the liability risks in this agreement?"

What she receives is an automated risk assessment. The plugin identifies critical clauses and potential issues, and it uses a RED/YELLOW/GREEN risk framework to do so. According to the listing, every piece of AI-generated analysis from the plugin carries confidence scores and clear disclaimers that it does not constitute legal advice, so she reads the result with that limit in mind.

Suppose further that the analysis flags an issue that she cannot judge alone. For cases that need professional expertise, the plugin connects users to LegalZoom's network of licensed attorneys. After reading the analysis, she turns to the plugin's attorney-assist skill, which requires a LegalZoom Business Attorney Plan, and schedules a consultation with a licensed attorney about the flagged issue.